A value of 0 does not mean "fetch nothing" when capping a vault listing in the Anthropic Terraform provider. The `anthropic_beta_vaults` data source treats 0 the same as leaving the cap out, and fetches every item in both cases. A configuration that wants fewer vaults gives a maximum count as a number, and the argument that holds it is `max_items`. Both blocks here fetch all items:

```hcl
data "anthropic_beta_vaults" "unset" {}

data "anthropic_beta_vaults" "zero" {
  max_items = 0
}
```